Finding out who sent an agent-to-agent message in a Claude Managed Agents session (beta, Claude API) takes two fields of the delivery event, `agent.thread_message_received`. The sending thread's public ID, which uses the `sthr_` prefix, is always given in `from_session_thread_id`. A name is a different matter: a message from a callable agent can carry that agent's name, while a message from the primary agent has none. That optional name field is `from_agent_name`.